# Reference Card: Remesh Connector Tools by Verb

Remesh is a research platform, and its connector in the Claude marketplace links a Remesh workspace to Claude. The marketplace listing names 24 tools, each starting with a verb. Sorting them by that verb makes the set easier to remember.

**Create (three tools).** The creation tools are `create_conversation`, `create_conversation_messages`, and `create_sections`.

**Duplicate (three tools).** Conversations, messages, and sections each have one: `duplicate_conversation`, `duplicate_message`, and `duplicate_section`.

**Delete (two tools).** The listing shows `delete_message` and `delete_section`.

**Continue (one tool).** This verb belongs to `continue_auto_dg_flow`, which rounds out the tools for creating and editing conversations.

**Estimate and apply (one tool each).** Both concern audiences: `estimate_audience_count` and `apply_recruit_audience`.

**Export (one tool).** The single export tool is `export_conversation_data`.

**Get (twelve tools).** Half of all the listed tools use this verb. Six of them retrieve conversation content and data: `get_conversation`, `get_conversation_messages`, `get_message`, `get_conversation_meta_stats`, `get_basic_question_info`, and `get_basic_segment_info`. The other six serve analysis: `get_analysis_result`, `get_correlation_matrix`, `get_crosstab_participant_stats`, `get_quantitative_stats`, `get_relevant_insights`, and `get_relevant_responses_and_poll_results`.

A few patterns help with recall. Messages and sections each appear under create, duplicate, and delete. Three names end in `_stats`, and two begin with `get_basic_`. The word "audience" occurs only in the estimate and apply tools.